**No camera, no mic, can't share either. Zoom Video SDK on macOS. Where do I look?**

Look in two places, following the macOS common-issues guide in the Zoom plugin from Anthropic's `knowledge-work-plugins` repository.

One is permissions. Check the macOS privacy permission prompts, and check the app's entitlements.

The other is inside the app itself. Confirm the device selection, meaning which device is chosen, and confirm the active session state.

The Zoom plugin's guide groups camera, microphone and sharing under a single heading, "Camera/mic/share unavailable", so these same checks apply whichever of the three is missing in your Video SDK app.